**Q: Excel vs. Outlook connector usage. Is there a breakdown?**

There is. In the Claude API's Get Connector Usage response (`GET /v1/organizations/analytics/connectors`), each row has an `office_metrics` object reporting that connector's Office Agent activity per Office product, under the keys `excel`, `outlook`, `powerpoint` and `word`. Each key holds `distinct_session_connector_used_count`, the number of distinct Office Agent sessions in which the connector was used. For Excel, read `office_metrics.excel.distinct_session_connector_used_count`.

The value is approximate in date-range mode (requests using `starting_date`), with typical error under 2%, and it is null on aggregated rows where a distinct count cannot be computed. Access needs a Claude Enterprise plan and an API key with the `read:analytics` scope.